**Q: I keep hearing about dynamic filtering for Claude's web search. I assumed it's an opt-in setting. Which flag enables it?**

You don't need to opt in when two conditions hold. The model has to be Claude 4.6 or later, and the web search tool version in your Messages API request has to be `web_search_20260209` or a later one. With both in place, dynamic filtering is on by default.

The version is set by the `type` field of the tool's entry in your `tools` list:

```json
{
  "type": "web_search_20260209",
  "name": "web_search"
}
```

Dynamic filtering means Claude runs code that filters the search results, so only relevant content enters the context window.